**Keeping long-session transcript files from growing in Claude Code**

A long `-p` run or Agent SDK session can build a large transcript file. Claude Code v2.1.287 or later can trim it: following every compaction, if the file is larger than 5 MB, the history preceding that compaction is dropped. From v2.1.296, trimming is skipped when it would save under 10% of the file's size. Resuming brings back the same conversation whether or not a trim took place. The switch is `CLAUDE_CODE_TRANSCRIPT_LOCAL_GC` with the value `1`. It belongs in the launching environment, because an entry in a settings `env` block does not enable it.

```powershell
$env:CLAUDE_CODE_TRANSCRIPT_LOCAL_GC = "1"
```